**Cost and response time matter a lot for our support chat. How do I stop Claude Sonnet 5.6 from thinking?**

You can't turn it off: Claude Sonnet 5.6 always thinks. The `"between_tools"` type that works on Claude Sonnet 5.5 gets a 400 error from the Claude API, `"thinking.type.between_tools" is not supported for this model.`, and on Claude Sonnet 5.6 the message continues by advising `"thinking.type.adaptive"` with `"output_config.effort"` set to `"low"`.

Effort is the control that you do have. Begin at `low` to limit the cost and latency that always-on thinking can add:

```json
{
  "thinking": {"type": "adaptive"},
  "output_config": {"effort": "low"}
}
```

Omitting `thinking` selects adaptive thinking as well.